**Q: How do I create a memory store for Claude Managed Agents in Python? And is the description just a label for me?**

The description matters to the agent: it is passed along so the agent knows what the store holds. A memory store (beta) is a collection of text documents that persists across sessions, and you create it with a `name` and a `description` in the Python SDK:

```python
store = client.beta.memory_stores.create(
    name="User Preferences",
    description="Per-user preferences and project context.",
)
print(store.id)  # memstore_01Hx...
```

Keep the returned `id`, which has the form `memstore_...`. That value is what you supply when you attach the store to a session.